An asserted negative is a real answer in which the model states that nothing is there, such as "no vulnerabilities found." A grader in a Claude API eval has to keep it distinct from a non-answer, where the output was empty, crashed, truncated or unparseable. If the two share a label, a runner that errors on every input earns the same score as one that looked carefully and found nothing. Detection, classification and retrieval evals carry this risk whenever "none" is a valid answer.